Support agents at a software vendor want to type to customers during a call from inside the company's own Windows app. They ask for bold text and links, notes that only one person sees, replies kept together, and notice when a file is sent. Noah has to find out what the SDK offers.

The zoom-meeting-sdk-windows skill, found in the partner-built Zoom plugin in Anthropic's knowledge-work-plugins GitHub repository, has a Chat Guide at `examples/chat.md` on sending and receiving messages with the Zoom Windows Meeting SDK.

Each request has a matching topic there. The guide covers rich text formatting, specifically bold, italic and links. It covers private messages and threading. It also covers file transfer events. The skill files the guide among its examples, which it describes as complete working code, so Noah can start from it directly.